Two colleagues clone the same spreadsheet chat, and each fails on the very first request, with different errors. The debugging table of the assistant-ui × Claude Managed Agents quickstart (anthropics/claude-quickstarts) covers both.

One sees `No agent ID`. The likely cause is that provisioning hasn't run in that directory, so no `claude-lock.json`, the file holding the agent and environment IDs, sits beside `package.json`. It may also have stopped partway. Run it again and read its output:

```bash
ant apply agents environments
```

The other gets a 404 on the first call. Two causes are likely: the organization has no Managed Agents access, or the agent recorded in `claude-lock.json` was archived. In the archived case `ant apply` says so, and `--force` creates a replacement.